**Can I start Enterprise Frontier Safeguards with a temporary bucket and swap it later?**

*On Claude Platform on AWS. Our permanent bucket isn't ready, so I thought I'd use a placeholder and clean up afterward.*

That cleanup would be limited, so pick carefully. With Enterprise Frontier Safeguards (EFS, in beta), saving a bucket under **Safety Case and Transcript storage**, the setting for where your team's readable Transcripts and Safety Cases go, means you can't clear that setting for as long as the workspace is on EFS. Moving to a different bucket starts with asking your Anthropic account team.

There's a second commitment. As soon as a workspace uses the bucket, the bucket is tied to that organization and its storage destination can't be deleted. Treat that tie as permanent.